**`MessageAccumulator` inside `subscribe()` (Anthropic Java SDK)**

`MessageAccumulator`, the Anthropic Java SDK helper that builds a `Message` from Claude API streaming events, works with asynchronous streams from within the `subscribe()` lambda. The call `messageAccumulator.accumulate(event)` records the event, and `contentBlockDelta()` chains directly onto it to reach the streamed text. `onCompleteFuture().join()` waits for the stream to finish, and `message()` follows. Below, `client` is an `AnthropicClient`, `createParams` is a `MessageCreateParams`, and `IO.print` is JDK 25's print method.

```java
MessageAccumulator messageAccumulator = MessageAccumulator.create();

client.async().messages()
    .createStreaming(createParams)
    .subscribe(event -> messageAccumulator.accumulate(event).contentBlockDelta().stream()
        .flatMap(deltaEvent -> deltaEvent.delta().text().stream())
        .forEach(textDelta -> IO.print(textDelta.text())))
    .onCompleteFuture()
    .join();

Message message = messageAccumulator.message();
```